**Getting import errors on my first TypeScript computer use driver. Where do the base class and its option and result types live?**

They all come from `@anthropic-ai/sdk/helpers/beta/toolsets` in the Anthropic TypeScript SDK. A driver is your code that operates the desktop for Claude's computer use tool, and you write it as a subclass of `BetaAbstractComputerToolset20260801`, which is in beta. The same path exports `BetaComputerToolsetOptions`, `BetaScreenshotResult`, `BetaComputerCursorPositionResult` and `BetaToolsetCallContext`. Your constructor accepts a `BetaComputerToolsetOptions` object and hands it to `super(options)`:

```typescript
import {
  BetaAbstractComputerToolset20260801,
  type BetaComputerCursorPositionResult,
  type BetaComputerToolsetOptions,
  type BetaScreenshotResult,
  type BetaToolsetCallContext
} from "@anthropic-ai/sdk/helpers/beta/toolsets";

class KioskDesktop extends BetaAbstractComputerToolset20260801 {
  constructor(
    private display: Display,
    options: BetaComputerToolsetOptions = {}
  ) {
    super(options);
  }
}
```

`Display` here stands for your own wrapper around whatever controls the desktop, such as a VNC client or `xdotool`.